**Compliance API content deletion: scope and limits**

The Compliance API lets Claude Enterprise organizations delete four kinds of claude.ai content: chats, files, project documents, and entire projects. A delete that succeeds is permanent, with no recovery window afterward. Permanent does not mean thorough, however, because related content can survive. For instance, deleting a chat leaves the code artifacts that Claude created in it, and those need Delete code artifact.